**Questions and answers: structured outputs on Claude 5.5 and earlier**

These answers cover structured outputs, meaning schema-constrained JSON outputs and strict tool use (`strict: true` on tools), on Claude Mythos Preview and models numbered 5.5 or lower.

**If the API accepts my schema, will the output be correct?**
Acceptance isn't always enough. A reference to the root schema, written `"$ref": "#"` and placed outside `$defs` and `definitions`, is accepted. Claude 5.5 and earlier models can't nest a value at that position, and the result is an empty or invalid value with no error.

**Does `schema_enforcement_failed` tell me when that happens?**
No. That stop reason is never returned by Claude 5.5 and earlier models, Claude Mythos Preview included. Inspect the parsed output in your own code.

**My progress display updates in small steps while streaming. Is that a fault?**
It matches expected behavior. Compared with later models, Claude 5.5 and earlier deliver a streamed structured output in smaller pieces.

**Are my prompts kept when I use a schema?**
Prompts and Claude's outputs are not stored. Only the JSON schema is cached, for up to 24 hours counted from the last time it was used. Because of this, zero data retention (ZDR) eligibility for the feature is qualified, and Covered Models are subject to restrictions.

**Is strict tool use treated differently for retention?**
The same terms apply, because strict tools share the grammar pipeline that JSON outputs use.

**Can I send more than 20 tools?**
The limit of 20 per request on these models counts only tools set to `strict: true`. A request with 20 strict tools and several non-strict ones stays within it.